An IT manager wants to skip legal review of an AI tool that summarizes staff activity for team leads. His reasoning is that no customer will ever see it.

The aia-generation skill, which runs AI impact assessments in the AI Governance plugin of Anthropic's claude-for-legal repository, warns against exactly that reasoning during regulatory classification. It tells Claude not to assume that internal-only systems are out of scope. The skill's stated reason is that most regimes treat employee data as personal data and treat employee monitoring as consequential. "Most" is not "all," so the instruction ends with a check: "Verify the specific rule." The tool's internal audience therefore doesn't settle the question, and the answer depends on the rule in each regime that applies to the company.